If a Max, Pro, or Free user had Claude Haiku 4.5 chosen in chat, Claude Cowork, or Claude Design, that selection changed on October 29, 2026, the day Anthropic removed Haiku 4.5 from the model selector (the menu for picking a model). Claude moved those users to the replacement model, Claude Haiku 5.5.